**Moving a List Events call between platforms**

A developer who ports a request for a Managed Agents session's events between the Claude API, Claude Platform on AWS and Google Cloud (Anthropic managed) changes three things: the base URL, the way the request authenticates, and the way the workspace is named. For instance, AWS takes the workspace ID in a header, while Google Cloud takes it in the URL path. What stays fixed in the documented requests to this beta endpoint is a pair of headers, `anthropic-beta: managed-agents-2026-04-01` and `anthropic-version: 2026-10-21`.